**Q: Before I ship this: I want Claude to return word counts per chapter, and chapter names vary by book. Is `z.record()` safe with structured outputs?**

Avoid it, because it fails silently. With the Claude API's structured outputs, the SDKs send a dictionary field, whether Zod's `z.record()` in TypeScript or `dict[str, float]` in Python, as an object with no keys. The field comes back as `{}` and no error is raised.

There are two fixes. When the keys are known ahead of time, list them as explicit properties. Yours vary, so use an array of `{key, value}` items, which yields data like this:

```json
[
  {"key": "Prologue", "value": 1200},
  {"key": "The Harbor", "value": 4350}
]
```

Convert the array to a map in your code afterwards.